For embedded Zoom meetings, the Zoom plugin in Anthropic's knowledge-work-plugins repository sets an order of use. Either `build-zoom-meeting-app` or `build-zoom-bot` is preferred as the starting point. Platform detail comes afterward, from a background reference that covers embedded meetings in web, mobile, desktop and Linux bot environments. That second-stage reference is the skill named `build-zoom-meeting-sdk-app`, which states this ordering itself.